**A catalog of Anthropic SDK helpers and the code each one replaces**

The Anthropic SDKs include helpers that take over routine work around the Claude API. Each entry states what the helper does and what it relates to.

**Tool runner.** Tool use is a loop: Claude calls a tool, the tool runs, and the result goes back. The tool runner operates that loop, executing your tools on Claude's call and returning their results.

**Tool runner compaction helper.** On-demand compaction in the Messages API replaces earlier messages with a summary that Claude writes at your application's request. This helper is a method on the tool runner, and it sends the compaction request after the current turn and its tool calls have finished.

**Memory tool helpers.** The Messages API memory tool gives Claude a directory of memory files in which it stores and reads information across conversations. The helpers cover the tool's interface and its tool-use loop. Storage is the only part your code provides.

**Typed structured output helpers.** Structured outputs make Claude's response conform to a JSON schema that you supply. These helpers derive the schema from a type defined in your code and parse the response back into that type. They concern the response. Tool inputs are the job of strict tool use, which holds them to the tool's JSON Schema, and requiring a tool call in place of a direct answer is the job of forced tool use. Both of those are Messages API features.

**SDK middleware.** This hook runs your own code at two moments: before a request is sent and after its response is received. It surrounds individual requests, whereas the tool runner drives the exchange of tool calls and results.